**Candidates for a board-game rulebook bake-off**

A board-game publisher wants to try several recent Claude models on the agent that proofreads rulebooks. The developer is filling a list of IDs to test and needs to know which newer ones can run in hosted sessions.

Claude Managed Agents (beta, header `managed-agents-2026-04-01`) supports these 5-series and preview models:

- Fable: `claude-fable-5-2`, `claude-fable-5-1`, `claude-fable-5`
- Mythos: `claude-mythos-5-2`, `claude-mythos-5-1`, `claude-mythos-5`, `claude-mythos-preview`
- Opus: `claude-opus-5-6`, `claude-opus-5-5`, `claude-opus-5`
- Sonnet: `claude-sonnet-5-6`, `claude-sonnet-5-5`, `claude-sonnet-5`
- Haiku: `claude-haiku-5-5`

The ID goes in the `model` field of the agent definition, as in this Python call:

```python
agent = client.beta.agents.create(
    name="Rulebook Proofreader",
    model="claude-sonnet-5-6",
    tools=[{"type": "agent_toolset_20260401"}],
)
```

Several 4-series models are supported too, so this list covers only the newer part of the range.